**Auto-allow in auto mode, by Claude Code version**

Auto-allow, the sandbox mode in which Claude Code approves most sandboxed Bash commands, interacts with auto mode differently depending on the version. Auto mode is the permission mode in which a classifier reviews Claude's actions. In Claude Code v2.1.345 and later, auto-allow doesn't approve commands in auto mode. On versions before v2.1.345, commands that auto-allow approves can skip that classifier.